The Vibe.co connection, which links the Vibe.co streaming TV ad platform to Claude, includes tools for campaigns, strategies and advertisers. Its campaign tools are `create_or_update_campaign`, `publish_campaign`, `list_campaigns` and `get_campaign_details`. For strategies it has `list_strategies` and `get_strategy_details`. For advertisers it has `list_advertisers` and `get_advertiser_details`. All eight names appear in the tool list on Vibe.co's Claude marketplace listing.